To keep answers tied to retrieved material, the Claude Cookbook's July 2, 2024 guide to RAG (retrieval augmented generation) gives Claude two instructions. One asks it to remain faithful to the supplied context, with a single exception for cases where it is 100% sure it already knows the answer. The other asks it to answer directly, without an opener like "Here is the answer". Tags separate the inputs: `<query>` surrounds the user's question and `<documents>` surrounds the context. These elements make up the prompt inside the Level 2 Python function `answer_query_level_two`.